**Q: Cloud versus self-hosted environments in Claude Managed Agents: same ZDR status or different?**

Different, under one condition. Claude Managed Agents (beta) as a product is not eligible for zero data retention (ZDR). The lone exception is self-hosted Managed Agents under Legacy ZDR, and both parts of that phrase matter: the sandboxes run on your own infrastructure, and Legacy ZDR applies.

An environment created like this, with the Python SDK, is a cloud environment and is not ZDR eligible:

```python
environment = client.beta.environments.create(
    name="python-dev",
    config={
        "type": "cloud",
        "networking": {"type": "limited", "allow_package_managers": True},
    },
)
```

Sessions in Managed Agents are stateful resources, and their transcripts persist until you delete them.